A language-tutoring app shows learners corrections written by Claude. Now and then a learner reports an odd correction, and the developer tries to work out which API call produced it by comparing timestamps, which fails when many learners are active in the same second.

The app uses Claude Models on Google Cloud (Anthropic managed), the Claude API run by Anthropic and reached through a Google Cloud project. Successful responses from this offering include a header named `request-id`.

Since the odd correction came back in a successful response, that response had the header. The developer can read `request-id` from each successful response and save the value in the same database row as the correction. A learner's report then leads to the stored row, and the row holds the ID of the request behind it.